The administrator of a language-tutoring site has to decide what access to grant the backend that asks Claude to correct students' essays. He has been guessing at roles in the Google Cloud project and wants the actual requirement.

For Claude Models on Google Cloud (Google managed), the offering Google runs within Agent Platform, the requirement is a single named permission. Whichever identity makes the calls must hold an IAM role containing `aiplatform.endpoints.predict`. Agent Platform User, whose identifier is `roles/aiplatform.user`, is one role that includes it, so assigning that role to the essay backend's identity meets the condition. Since the rule is about the permission, a different role that includes `aiplatform.endpoints.predict` qualifies too. Google Cloud's documentation has further details under "Enable partner models".